To save migration work, a customer-support chatbot vendor wants to keep using the busy workspace it has run for months. The vendor is approved to offer Enterprise Frontier Safeguards (EFS) on Claude Platform and assumes that flipping EFS on will bring every stored request under the log of Anthropic staff access.

That assumption can fail. The log is Access Transparency, which records when Anthropic personnel access covered data and turns on permanently with EFS. When EFS is enabled on an existing workspace that carries traffic, some requests can remain outside Access Transparency's coverage for the whole time they're retained.

The vendor has two routes. It can reuse the workspace by following Anthropic's guidance titled Existing workspaces and Legacy ZDR and accept that gap. It can also use **Create workspace** on the Claude Console's Workspaces page and select **Enterprise Frontier Safeguards** at creation.